**30 cases but 60 lines in `results.jsonl`. Duplicates?**

*Looking at `v2/` from `/claude-api hillclimb`, with `"reps": 2` in the state file.*

Those aren't duplicates. A rep is one repeat run of a case, and `results.jsonl` holds one JSON object per (case, rep) pair. Thirty cases at two reps gives sixty lines.

Next to it is `summary.json`, the per-variant header, where a variant is the baseline or one round's version of your Claude app. In the default hill-climbing layout the pair shows up in every variant's folder:

```
baseline/  results.jsonl  summary.json
v1/        results.jsonl  summary.json
v2/        results.jsonl  summary.json
```

If `baseline/` ran the same cases with the same reps, it has sixty lines too.